**Installing from a plugin catalog Claude Code doesn't know yet**

Claude Code has to know a marketplace (a plugin catalog) before it installs from it, which normally means adding the marketplace first and installing second. Both steps collapse into a single command when the install names where the marketplace lives: a GitHub `owner/repo`, a git URL, a local path, or another form that `/plugin marketplace add` accepts. The plugin name stays bare, so you type `deploy-helper` and leave off any `@marketplace` suffix. This works inside a session and from your shell, and the option that carries the source is `--marketplace`.

```text
/plugin install deploy-helper --marketplace your-org/plugins
```